On Friday afternoons, Fatima, who heads workplace operations at a nonprofit, scrolls back through five days of the IT help channel and tallies requests in a spreadsheet. Searching for mentions misses many posts, because plenty of people never tagged anyone.

Claude Tag can post a summary of the week's requests as a routine, a task it repeats at a set time. The summary includes posts that did not tag Claude, so it covers the requests Fatima's searches miss. When she states the time for the routine, she adds her time zone to it. In the channel she might write:

```
@Claude post a summary of this week's requests here every Friday at 4 pm Eastern Time.
```

The weekly summary then appears in the channel.